**Authenticating Claude Code to Amazon Bedrock without AWS credentials**

Most ways of connecting Claude Code to Amazon Bedrock rely on AWS credentials, such as an access key or the temporary credentials from a browser sign-in. One method replaces them with a bearer token. Its scope is narrow, since Amazon Bedrock is the only service for which that token works. The name of this method is the Amazon Bedrock API key.